**Test setup**, in the Claude Console, checks whether a resource control policy (RCP) change has let Anthropic reach an Enterprise Frontier Safeguards (EFS, in beta) customer-owned storage bucket on Amazon S3. When a policy still blocks Anthropic, the result shows several failed checks. An exception narrower than Anthropic's entire AWS account, `804820989669`, should be sufficient, but the only passing tests Anthropic has seen used the account-wide version.